Dropping content blocks that have no text is a mistake when rebuilding the assistant message after a tool call in the Claude Messages API. One such block, carrying an empty string and a `signature`, is still required during tool use and must travel back with the `tool_use` block (the tool call). It is the `thinking` block:

```json
{ "type": "thinking", "thinking": "", "signature": "EosnCkYICxIMMb3L" }
```